The `k12-lesson-plan-creation` skill from Anthropic carries a revision into the finished documents in the way that the file for the current output path describes. After the baseline file `lesson.json` is edited, the two paths behave differently. For Docs and canvas, Claude updates only the parts and pages whose content changed. For Word, the documents are re-rendered.